**Our team writes Python, TypeScript and Go, and we host our own Claude Managed Agents environments. Is the worker a different class in each SDK?**

The name is the same everywhere: `EnvironmentWorker` is the worker class for self-hosted environments in Managed Agents (beta). Only the import location changes with the language.

- Python: `anthropic.lib.environments`
- TypeScript: `@anthropic-ai/sdk/helpers/beta/environments`
- Go: `anthropic-sdk-go/v2/lib/environments`

In Python, for example, the import reads:

```python
from anthropic.lib.environments import EnvironmentWorker
```

Note that the TypeScript path goes through `helpers/beta`, whereas Python and Go both use `lib` followed by `environments`, so the paths can't be derived from one another.